**Prompt Generator**

Anthropic's Prompt Generator tool was introduced on May 10, 2024. Its purpose was to help users create high-quality prompts tailored to specific tasks. The date and the purpose are given in an evaluation answer in the Claude Cookbook guide "Retrieval augmented generation" (July 2, 2024), which the judge model, Claude 3.5 Sonnet, accepted as matching the reference answer.